Jackie Bow, technical lead for Anthropic's Detection Platform Engineering team, applied "the bitter lesson" to security operations. The term comes from AI research and refers to the observation that encoding human-specific reasoning into models underperforms giving them general capabilities. Bow put it this way: "We spent years building systems that encoded how humans investigate. The next generation of tools should give models the capability to investigate and let them find better approaches than we would have prescribed."